"Is this customer likely to buy more, and who has been active there?" A customer success manager gets that question from her boss about a company she inherited last week. She wants one clear view of the company and of her main contact there.

The Common Room plugin for Claude has a feature for this called Account & Contact Research. It looks up any account or contact and, in the words of the plugin's listing, gives "a clear picture." That picture includes buying signals, activity history, scores, CRM (customer relationship management) data, and enrichment from RoomieAI and Spark.

Because the lookup works on either an account or a contact, she can research the company and then the individual. Buying signals speak to the first half of her boss's question, and activity history speaks to the second half.